Finding out how much Claude Tag spend belongs to each person takes an API call rather than a visit to claude.ai. Per-user figures come from the beta cost endpoint of the Usage and Cost Analytics API, which Claude Enterprise organizations can use. Questions about which channel or which kind of work the spend went to are answered in claude.ai, where those two views, though no per-user one, appear on the analytics page at `claude.ai/analytics/claude-tag`.